Farah is reconciling two numbers for a capacity report at her biotech firm: how many times the launch script ran, and how many Claude Code sessions started. They never match, and she is about to file a bug.

The mismatch is expected in a Claude Code self-hosted environment (public beta, Team and Enterprise plans). The orchestrator starts runners as sessions queue, and `claude_code_self_hosted_orchestrator_spawn_hooks_total{result}` counts the cumulative outcomes of its `spawn-runner` hook: `ok`, `retryable`, or `non_retryable`. Those are hook invocations by the orchestrator. The runner's `claude_code_self_hosted_runner_sessions_started_total` counts something else, the session child processes that runners spawn.

The two are not comparable. Runner capacity above one, warm pools, and runners spawned again for the same session all make them diverge. For her report, Farah should read hook outcomes from the first series and take the fleet's session starts from `sum()` over the second.